**What `input_tagging` finds in `user` messages**

`input_tagging` in the Claude apps gateway tags text in `user` messages for an Amazon Bedrock guardrail, and those messages hold more than what a developer typed. Claude Code adds its own text to them, such as system reminders. Administrators should therefore check on a test gateway that the guardrail doesn't block ordinary requests. The key goes in a Bedrock upstream's `guardrail` block and requires Claude Code v2.1.316 or later on the gateway server.